**Writing the loop for long-running tool calls**

A developer who wants Claude's tool calls to keep running while the conversation moves on has to write the request loop by hand, sending each request straight to the Messages API. The reason is a compatibility limit of async tools on the Claude API. Among the features that can't be used with them is the SDK helper known as the tool runner.